Assure, the insurance orchestration platform from DXC Technology, does not send every decision to the same model. Anthropic's case study on DXC says the company routes work across model tiers. Simple triage runs on lighter tiers, and a claims file of a hundred pages goes to a frontier model, the class DXC reserves for files of that size.